The finance lead at a dependency-upgrade service asks how much more each job will cost if the coding agent is allowed longer replies. The developer needs a reference point before changing the output cap, the limit on tokens a model writes per turn.

Anthropic's internal cap benchmark of about 130 repository tasks gives cost per attempt at a 16,384-token cap and at a 64,000-token cap. Claude Opus 5.5 went from $3 to $4 USD, and Claude Fable 5.2 from $6 to $19 USD, both at list prices. Claude Fable 5.1 went from $8 to $13 USD, priced as a customer is billed, with a 5-minute prompt cache. The cheaper attempts often failed: Claude Fable 5.2 solved about 20% at the low cap and 77.4% at 64,000. The developer should therefore report cost per solved task alongside cost per attempt.